The `chat()` method of `InstantCompactingChatSession`, in the Claude Cookbook's Python recipe "Session memory compaction", checks the context limit before it adds the new user message to the history. It sums the current context tokens and a token estimate for the message from the `estimate_tokens` helper, then calls `compact()` if the total reaches `context_limit`. By then the session memory, a summary of the conversation, has already been built in the background, so `compact()` only swaps it in.

```python
if self.current_context_window_tokens + estimate_tokens(user_message) >= self.context_limit:
    self.compact()
self.messages.append({"role": "user", "content": user_message})
```